An engineer comparing language models notices that all her candidates answer one-off questions about equally well, and she wonders what test would actually separate them. The Tasklet team's experience points to iteration. After years of production work with every major model family, they found that most models handle single-turn questions well and that the gap appears when a task needs repeated steps. CEO Andrew Lee described it in Anthropic's case study: "For tasks where it's not just one question and one response, but where you need to call a tool, think, and iterate, the other models get off track after a few iterations." He added, "Claude can just iterate a lot longer at a high quality level." The comparison is Lee's own, made when Tasklet's product ran on Claude Sonnet 4.6 and Claude Opus 4.6.